The `prompts` capability is what a Model Context Protocol (MCP) server declares to show that it supports prompts, meaning prompt templates exposed to clients. In specification version 2026-07-28, any server supporting prompts MUST declare it in its `DiscoverResult`:

```json
{
  "capabilities": {
    "prompts": {
      "listChanged": true
    }
  }
}
```

Inside the capability, `listChanged` indicates whether the server will emit notifications when its list of available prompts changes.